Nothing gets through from a bakery chain's ordering agent to the inventory tools running in its back office, and the developer's first instinct is to rewrite the tool server. The stack is an MCP tunnel on Claude Platform, a research preview feature, and the failure sits earlier than the tool server: the tunnel itself won't connect.

The first place to look is the log output of cloudflared, the component that makes the outbound connection to the tunnel edge. Two causes are common. One is the `TUNNEL_TOKEN`, which may be missing, expired, or copied incorrectly. The other is a firewall that blocks outbound TCP/UDP on port 7844 to the edge.

The bakery developer should settle this layer first, because tunnel failures are diagnosed in order: outbound connection, then inner TLS to the proxy, then routing and IP validation toward the upstream MCP server.